Each time the developer of a genealogy research site wants to try something against the Claude API, she opens an editor, writes a few lines of glue code, runs it, and squints at the raw result. She would rather type one command in the shell that she already has open.

Anthropic's command-line tool for the Claude API is called `ant`, and it covers this need. Every API resource appears as a subcommand, so the Messages API, for instance, is reached through `ant messages create`. The tool also formats its output, filters responses, and accepts input from YAML or JSON files, so a request that she keeps in a file can be fed in directly.

```bash
ant messages create \
  --model claude-opus-5-6 \
  --max-tokens 1024 \
  --message '{role: user, content: "Explain what a parish register is."}'
```

The command works once `ant` is installed and authenticated, for example with `ant auth login`.